Marek's workaround seemed sensible: feed the agent the same service logs again, then ask for its plan. His fleet-maintenance app had flagged the wrong vans last week, and the agent could no longer produce the plan behind that job.

The trick fails with dynamic workflows in Claude Managed Agents (beta). The agent writes a workflow to start a run, and a new run has a new workflow. Whatever the agent prints after a repeat describes the repeat, so he should never have the work run again for this purpose.

Last week's run left evidence that costs no paid turn to read. Its phases are in `workflow_run.created`. Each thread's first input is an `agent.thread_message_received` event on that thread's stream, and agents the workflow defined have their `system` on the thread's `agent`. Any fix he bases on these is an inference from events and threads, and he should describe it so.